Section 10.1.1, Informed Consent Process, of the NIH/FDA clinical protocol template in the anthropics/healthcare clinical-trial-protocol skill addresses consent for screening. The protocol is asked to state whether a separate screening consent will be used. The template then sets a condition: "If a separate screening consent will not be used, the study consent must be signed prior to conducting study screening procedures."